**Uploaded my rubric as a file. What does the Python call look like to use it in a Claude Managed Agents outcome?**

Reference the file's ID in the `rubric` field of a `user.define_outcome` event. Below, `session` is an existing session in the Managed Agents beta and `rubric` is the Markdown file uploaded with `client.files.upload(...)`:

```python
client.beta.sessions.events.send(
    session_id=session.id,
    events=[
        {
            "type": "user.define_outcome",
            "description": "Build a DCF model for Costco in .xlsx",
            "rubric": {"type": "file", "file_id": rubric.id},
            "max_iterations": 5,
        }
    ],
)
```

The agent starts on the `description` when it receives this event, so don't follow up with a kickoff `user.message`. `max_iterations` is optional, defaulting to 3 with a maximum of 20. Other sessions can reuse the same `file_id`.